A commercial bakery's purchasing lead wants a short list of the wholesaler sites configured for Claude in Slack that need someone's sign-off. Today the developer tags them by memory in a shared note.

Claude Tag's Activity Feed already marks them. Each site rule is a domain entry, and its `ccr_agent_proxy_rule_created` and `ccr_agent_proxy_rule_updated` events carry an `action` field. An entry that requires approval has `action` set to `require_approval`. The other two values are `allow` for an allow entry and `deny` for a block entry.

Because each event shows the entry after the change, the developer keeps the latest event per `rule_id`, drops rules with a later `ccr_agent_proxy_rule_deleted` event, and filters on `require_approval`. Entries last changed while the Compliance API was off won't be reflected, so reading the domain entries with the Claude Tag API (beta, Claude Enterprise only) is the check.